**One host or two on the MCP allowlist?**

*Quick check before I send a request to whoever runs our self-hosted Claude Managed Agents server. My agent will use an MCP server that authenticates with OAuth. Is listing the MCP server's host enough?*

For OAuth, it isn't. A self-hosted Claude Managed Agents server keeps an allowlist for MCP servers, and connecting an MCP server always requires adding that server's host to it. Using OAuth credentials adds a second requirement: the token endpoint's host has to be added too. Ask for both hosts in the same request. If the connection doesn't use OAuth credentials, the MCP server's host is the one to add. The hosted guides on the MCP connector and on authenticating with vaults explain how to connect the server and store its token.